A solo founder's coworking app lets people drop into a room that is already running. She knows she must draw the cameras of those already present, but she is unsure about timing and whom to leave out.

The Zoom plugin's Video SDK Web reference (partner-built, in anthropics/knowledge-work-plugins) gives a pattern for this in the Zoom Video SDK for Web. It waits about 500 ms after joining. It then attaches video only for users whose `bVideoOn` is true, skipping the local user by comparing IDs with `client.getCurrentUserInfo().userId`:

```javascript
import { VideoQuality } from '@zoom/videosdk';

const renderExistingVideos = async () => {
  await new Promise(resolve => setTimeout(resolve, 500));

  const stream = client.getMediaStream();
  const users = client.getAllUser();
  const currentUserId = client.getCurrentUserInfo().userId;

  for (const user of users) {
    if (user.bVideoOn && user.userId !== currentUserId) {
      const element = await stream.attachVideo(user.userId, VideoQuality.Video_360P);
      document.getElementById(`video-${user.userId}`).appendChild(element);
    }
  }
};
```

Each returned element goes into that user's own container.